**Troubleshooting: `~/.claude.json` could not be updated**

**Symptom.** Claude Code prints this notice on stderr, the standard error stream:

```text
Make this change again later: /home/user/.claude.json could not be updated, so it applies to this session only.
```

**Meaning.** A change meant for the `~/.claude.json` config file never reached the file. A sign-in and an answer to a trust prompt are examples of such changes. The change holds for the current session and no longer.

**Fix.** Repeat the change in a later session. If it was a sign-in, run `/login` again. If it was a trust prompt, answer the prompt again.

**If the fix doesn't help.** The same escalation steps serve for any Claude Code error that is undocumented or that survives its suggested remedy:

- **Diagnose the setup.** From your shell, `claude doctor` gives a read-only diagnostic of the installation. Inside Claude Code, the `/doctor` checkup goes further: it finds setup problems and fixes them.
- **Look for a known problem.** Active incidents are posted at status.claude.com, and existing issues can be searched at https://github.com/anthropics/claude-code/issues.
- **Report it.** `/feedback` sends the transcript and your description to Anthropic, and it offers to open a prefilled GitHub issue as well.

**Caveat on `/feedback`.** Sending to Anthropic requires authentication. With no Anthropic credentials configured, the command saves a local archive instead, and you can send that archive to your Anthropic account representative. The same happens on Amazon Bedrock, Google Cloud's Agent Platform, Microsoft Foundry, and other third-party providers. An organization's policy can also disable `/feedback`, in which case the command says so.